The Porkbun MCP server is "Built for autonomous use," according to its listing in the Claude marketplace. One feature that the listing gives in support concerns the server's write tools, meaning the tools that make changes. These attach an Idempotency-Key, and the listing says that as a result retries never double-charge.